A developer running a lunchtime session for colleagues wanted a small, ready-made example of going from a loose app idea to a written plan with Claude, without preparing a long brief. Anthropic's GitHub repository anthropics/cwc-workshops has one in its "How We Claude Code" workshop. The first phase starts from the file `how-we-claude-code/phase-1-exploration/PROMPT.MD`, whose request is one sentence:

```
I want to build a bill-splitting app, can you help me brainstorm with me on who the audience is, and then interview me in-depth using the AskUserQuestion tool about what to build, focusing on  pulling out any ambiguities to create a spec.
```

The user names the idea, a bill-splitting app, and asks Claude for help turning it into a spec, a written product specification. Phase 1 ships as a prompt only, so the developer has to run it to reproduce the spec. The workshop is a sample that is not maintained.